**Q: Ugh, I hit the little x on my incognito chat with Claude before copying the recipe we worked out. There's an undo or a "recently closed" list somewhere, right?**

Unfortunately you can't get back in. Clicking the "x" in the upper right corner is how an incognito chat is closed, and a closed one cannot be reopened, even when the click was accidental. Incognito chats are temporary conversations that aren't saved to your chat history, and Claude won't pull from them when searching previous conversations, so asking in another chat won't bring the recipe back either. Next time, save any important information somewhere else before you end the session.